A banner has been on Sofia's home page since her accounting firm moved Claude Desktop from a cloud provider to Claude Enterprise. She likes a tidy screen, and a button on the banner looks like a way to clear it.

That button is **Remove**, and she shouldn't click it. It deletes her migrated chats, sessions, and projects. The deletion includes any work she added after the migration, so a migrated project that she has kept building in Claude Enterprise would go too.

**Remove** appears in two places: the home page banner and **Settings > Privacy > Import**. Sofia still has reasons to visit that settings page, where **Add instructions**, **Add to memory**, and **Import…** bring over the rest of her setup. She uses those buttons and leaves **Remove** alone in both locations.